After a DevOps engineer moved the MCP Inspector behind an HTTPS reverse proxy, the design team reported that their MCP Apps stopped appearing, and the browser complained about mixed content.

By default, the MCP Inspector advertises the sandbox for MCP Apps, a separate listener, as `http://<bind host>:6275`. An `https://` page blocks that plain `http` address as mixed content. Behind TLS or a reverse proxy, the apps need their public addresses:

```
MCP_SANDBOX_FULL_ADDRESS=https://inspector-sandbox.example.com/sandbox
MCP_APP_ORIGIN_FULL_ADDRESS=https://inspector-apps.example.com
```

The first variable sets the sandbox's public address. The second is for apps that declare `_meta.ui.domain`. Each address needs its own hostname or port, and an address that shares the Inspector's origin is refused. With the Inspector at `https://inspector.example.com`, the engineer therefore can't reuse that origin with a different path, and she sets up the two extra hostnames.